A beekeeping log assistant written in Python serializes each conversation with `model_dump()` between sessions. Once summaries entered the history, reloading a chat began to fail with `messages.0.content.0.compaction.citations: Extra inputs are not permitted`.

The summary from on-demand compaction (beta, header `compact-2026-09-04`) is a signed `compaction` block, and the Claude API returns a 400 when it comes back mishandled:

- Added fields such as `citations: null` cause the validation error above. A plain `model_dump()` adds them, while `to_dict()` or `model_dump(exclude_none=True)` doesn't.
- An edited `signature` or `content` gives `compaction_signature_invalid` or `compaction_content_mismatch`.
- Summarized messages left in front of the block give `compaction_block_misplaced`.
- More than one block in a request is also a 400.

One rule covers all four: send exactly one block, the newest, first in `messages` and exactly as the API returned it.